Scrolling back through a session transcript, a theoretical computer scientist sees a line beginning with ERROR where she expected a tally of finished results. She wonders whether hours of work on her conjecture were damaged.

The session is running `/math-proof:siege` from the math-proof plugin for Claude Code. After each wave of parallel workers, the orchestrating session runs the bookkeeping script's `answers` command, which normally prints a status per query and a TOTAL line. If it prints an ERROR line instead, the skill says it is safe to correct the command and run it again. The run directory comes first, then the query stems:

```
SCRIPT answers DIR round2_q1
```

`SCRIPT` stands for the bookkeeping script and `DIR` for the run directory's absolute path. A stem is the query file's name without its extension, such as `round2_q1`.